The NIH-FDA clinical trial protocol template, which Anthropic's anthropics/healthcare repository provides for its clinical-trial-protocol skill, acknowledges in Section 6.3 that attempted blinding is sometimes known to be imperfect. The cause is obvious effects of the study intervention or control product in some participants, such as dry mouth, bradycardia, fever, injection site reactions and changes in laboratory data. Writers should identify these problems and describe any plans to assess or manage them, for example having endpoint measurements carried out by staff shielded from information that might reveal study group assignment.